A self-hosted worker that runs inside a Claude Managed Agents (beta) cloud sandbox with `limited` networking is one of the cases affected by the Claude API restrictions on limited sandboxes. Those restrictions make the API reject some calls that come from such sandboxes. They apply when `allowed_hosts` lets code in the sandbox reach `api.anthropic.com` and the code calls the Claude API.